# How to display three participants with the Zoom Video SDK for Windows

These steps follow the singleton hierarchy guide in the Zoom plugin of Anthropic's knowledge-work-plugins repository. They use the Canvas API, in which the SDK renders video directly into a window that the app identifies by its handle (HWND).

**Step 1: Create a window for every stream.** Each video stream needs its own HWND, so the local user and two remote users require three windows.

```cpp
HWND selfWindow = CreateWindow(...);
HWND user1Window = CreateWindow(...);
HWND user2Window = CreateWindow(...);
```

Each handle is later passed to the matching user's canvas, as in `user1->GetVideoCanvas()->subscribeWithView(user1Window, ...)`.

**Step 2: Wait for the session before fetching the local user.** Until the session is joined, `sdk->getSessionInfo()` gives back `nullptr`. The `onSessionJoin` callback is the point at which it becomes valid.

```cpp
void onSessionJoin() {
    IZoomVideoSDKSession* session = sdk->getSessionInfo();  // Valid
    IZoomVideoSDKUser* myself = session->getMyself();       // Valid
}
```

**Step 3: Subscribe when a user's video is on.** In `onUserVideoStatusChanged`, loop over the user list and skip anyone whose video status is off. The `hwnd` value should be the window that belongs to that user.

```cpp
void onUserVideoStatusChanged(..., userList) {
    for (auto user : userList) {
        if (user->GetVideoPipe()->getVideoStatus().isOn) {
            user->GetVideoCanvas()->subscribeWithView(hwnd, ...);
        }
    }
}
```

**Step 4: Guard against null objects.** The guide says to test SDK objects for `nullptr` before using them. Applied to a canvas, that means storing the pointer and subscribing only if it is set.

```cpp
IZoomVideoSDKCanvas* canvas = user->GetVideoCanvas();
if (canvas) {
    canvas->subscribeWithView(hwnd, aspect, resolution);
}
```